`/ship didn't commit or push by itself` and `Nothing pushed:` are openings of Claude Code messages on GitLab, Bitbucket, or Azure DevOps repositories. In VS Code and the Desktop app, the opening reads `/ship didn't commit or push anything`. Whatever follows those words names the cause. The next time you type `/ship`, or `/steward` (which starts Claude following up on an open pull request), repeat any base branch that you named earlier:

```
/ship origin/develop
```